Moving a recipe app's meal planner from Amazon Bedrock to Claude Platform on AWS raises a paperwork question for its developer: does each service need its own kind of ownership proof before the company's approved Anthropic programs can apply?

Both use the same kind. A linked cloud account is an account that you've proved you administer, and on AWS it's the AWS account. That link covers Amazon Bedrock and Claude Platform on AWS in the account. The developer enters the account's ID in Anthropic's Verification Portal, an admin runs a short setup, and the portal checks it. If Claude Platform on AWS is set up after linking, a refresh verifies the account again and adds a link that you can't undo yourself.

One exception changes the starting point. To get Enterprise Frontier Safeguards (EFS) or zero data retention (ZDR) on Amazon Bedrock, you start the link from AWS.